The policy-starter skill, part of the ai-governance-legal plugin in Anthropic's claude-for-legal repository, describes Approval and review as item 3 on its AI policy checklist. It covers who approves a new tool, who approves a new use case, how a review request gets filed and what the SLA is. Item 4, Disclosure, addresses five audiences: clients (in the case of firms), courts, counterparties, employees, and the end users of an AI feature. Each appears in the draft only if the user selects it.